The Slack admin's part in a Claude Tag setup is small. The admin approves the install of the Claude app in the Slack workspace on behalf of the person who is setting up Claude Tag. Approving the install does not require a Claude account. The remaining Claude Tag configuration takes place in the Claude console, and the person who requested the install handles it on their side.